# Test plan: effort and thinking combinations for a Claude Sonnet 5.5 client

This plan covers a client library that calls Claude Sonnet 5.5 through the Claude API and lets callers choose a thinking mode and an effort level (`output_config.effort`). Claude Sonnet 5.5 turns off up-front thinking with `{"type": "between_tools"}`, and some models, this one among them, limit effort while thinking is off.

| Case | `thinking` | Effort | Expected result |
|---|---|---|---|
| 1 | `"disabled"` | `high` | 400, message begins `To turn thinking off on this model, send "thinking": {"type": "between_tools"} instead of {"type": "disabled"}.` |
| 2 | `"between_tools"` | `high` throughout | Accepted |
| 3 | `"between_tools"` | `xhigh` or `max` | 400 `invalid_request_error` |
| 4 | `"between_tools"` | `high`, later `low` | 400 with a `messages.N:` prefix |
| 5 | `"adaptive"` or omitted | `xhigh`, or varying | Accepted |
| 6 | `"enabled"` | any | Rejected |

In case 4, assert that `N` points to the message that introduced the new level. The text resembles:

```text
messages.N: output_config.effort 'low' differs from the 'high' in effect before it; effort cannot change when thinking is disabled on this model. Use effort 'high', or enable thinking.
```

Case 6 guards against a literal reading of "enable thinking". Models that limit effort this way reject `"enabled"`, so the library's recovery path must send `{"type": "adaptive"}` or remove the field.

Add one negative test against a different model. `between_tools` works only on Claude Sonnet 5.5, and elsewhere the error starts with `"thinking.type.between_tools" is not supported for this model.` The library should also refuse, before sending, any thinking-off conversation that goes above `high` or changes level.